Dev, an electrician who runs his own small crew, keeps three separate tools open: a tax estimator, a withdrawal calculator and a Social Security timing chart. Each gives a tidy answer, yet none of them knows what the others assume, so he cannot see how claiming benefits later would change his taxes or which account he should draw from first.

Claude Opus 5.5 addresses that gap. It reads across a person's whole set of financial documents before it builds anything, and it links variables that most calculators handle in isolation: tax brackets, the order of withdrawals, and when Social Security starts. It then reasons through how those choices cascade over decades. Dev uploads his documents together and describes what he wants to understand. Because the output depends on what he provides, he should check any strategy with a qualified financial professional before acting.